A hardware product planner mapping the next generation of smartwatches asks how people will talk to AI in the coming years. Alan Cowen, founder of Hume AI, offered a forecast in Anthropic's case study on his company. "In a few years, voice AI will be omnipresent, serving as the primary interface for human-AI interactions," he said. He predicted that voice AIs will have human-level emotional intelligence and indistinguishable voices, will speak all languages, and will be embedded in almost every software product, smartphone, and wearable. The case study says Hume expects this shift because of voice's inherent advantages in speed and emotional expression. The planner files it as Cowen's prediction, not as something already achieved.